Halfway through a long grant application, a writing assistant on `claude-opus-5-5` gets a 400 from the Claude API: "The block is bound to a different conversation". The developer knows her code altered something Claude had already seen, but the history has dozens of messages.

She can narrow the search. A thinking block fails the prefix check because of what precedes it, so the edit sits before the first block the API names. She should also read the whole message. Where the API can tell, it says what changed: `system`, `tools`, the first message or block that differs, content that is missing or new, or an earlier thinking block that is missing or out of order. That wording can change, so code shouldn't match on it.

With no error, or one that names nothing, other signs give a starting point, such as a `prefix_binding_mismatch` entry in `input_transformations` or more output tokens.